**Generating many all-string tool schemas in Python**

When each argument of each tool is a mandatory string, a Claude API tool definition can be generated from just a name, a description and a dict of argument descriptions. The claims agent in the Claude Cookbook's Cost Optimization guide builds its 12 tools this way. Even the payout `amount` is declared as a described string and marked required. The function that does the expansion is the guide's own helper, `_tool`.

```python
def _tool(name, description, params):
    return {
        "name": name,
        "description": description,
        "input_schema": {
            "type": "object",
            "properties": {k: {"type": "string", "description": v} for k, v in params.items()},
            "required": list(params),
        },
    }

approve = _tool(
    "approve_claim",
    "Record an APPROVE decision.",
    {"claim_id": "Claim ID", "amount": "Payout in USD"},
)
```